**Q: We use InvokeModel on Amazon Bedrock. Where does the beta flag go if I want to change Claude's effort partway through a conversation?**

It goes in the request body. With the Amazon Bedrock InvokeModel API (`bedrock-runtime`), you enable per-message effort by listing the beta value in the body's `anthropic_beta` array instead of sending a header:

```json
"anthropic_beta": ["mid-conversation-output-config-2026-07-01"]
```

Per-message effort is the beta feature in which a `role: "system"` message with empty `content` carries a new level in `output_config.effort`. On `bedrock-runtime` it is available for Claude Fable 5.2, Claude Mythos 5.2, Claude Fable 5.1, Claude Opus 5.6, Claude Opus 5.5 and Claude Sonnet 5.6.